One set of credentials may not be enough when several kinds of Claude Platform resources are managed together, since what is required changes with the resource kind. A team may also have existing resources that it wants to bring in by import. Both situations arise with the same tool, Terraform, which can be used with Claude Platform resources.